An unattended agent should not mistake a failed read for a day with no news. One Claude Managed Agents sample avoids that by labeling a Slack channel or other input it could not read as unreadable. It also tracks a bookmark for each input in place of a fixed "last 24 hours" window, consults a ledger so items are not repeated, and re-reads its read-only preferences store at each run. Its Slack token stays in a vault, out of the sandbox's sight. These safeguards are the run steps of the `daily-brief/` quickstart.